Section 5.1, Inclusion Criteria, of the NIH/FDA protocol template in the clinical-trial-protocol skill (Anthropic's anthropics/healthcare repository) defines inclusion criteria as characteristics that define the population under study, meaning those every potential participant must satisfy to qualify for study entry. It instructs protocol writers to provide a statement that individuals must meet all of the inclusion criteria to be eligible, and then to list each criterion.